A Claude Code session that opens normally and then fails on its first request with "There's an issue with the selected model" may have a typo in its model value. A hint naming the closest match can appear on the Anthropic API, provided the value is a near spelling of a model name or alias and doesn't begin with `claude-`. Check the three places where a mistyped value still lets the session start: the `model` setting, `ANTHROPIC_MODEL`, and `--model`.